Tomasz does his university coursework on an Ubuntu laptop and has watched classmates on Macs use Claude Code through a window instead of a shell. He assumed there was nothing equivalent for his machine and had been borrowing a friend's computer.

The Claude desktop app is available for Linux, in beta, for Ubuntu and Debian. It is installed with apt or from a .deb package rather than through the macOS or Windows installers. Once it is installed, Tomasz opens Claude from his application launcher, signs in with his Anthropic account, and clicks the **Code** tab to reach Claude Code. Using the Code tab this way requires a Pro, Max, Ultra, Team, or Enterprise subscription.